Untapped value locked behind decades of data silos is the real prize of enterprise AI, in the view of a Bristol Myers Squibb executive who said that most such AI "stops at the chatbot." He credited Anthropic's Claude with providing the agentic capabilities, pace of innovation and security his company needs to connect its systems. The executive, quoted in Anthropic's case study "Speeding up new medicine discovery," was Greg Meyers, the company's EVP and Chief Digital and Technology Officer.